**Starting, checking, cancelling and deleting a message batch from Rust**

Submitting a batch (`POST /v1/messages/batches`), looking one up (`GET /v1/messages/batches/{message_batch_id}`) and cancelling one (`POST /v1/messages/batches/{message_batch_id}/cancel`) all hand back a `MessageBatch`. Removal is a separate operation, `DELETE /v1/messages/batches/{message_batch_id}`, with a `DeletedMessageBatch` result, while `GET /v1/messages/batches` gives a `Page<MessageBatch>`. The Anthropic Rust SDK nests all five under `client.messages().batches()`.

```rust
client.messages().batches().create(p).await   // p: BatchCreateParams
client.messages().batches().retrieve(p).await // p: BatchRetrieveParams
client.messages().batches().cancel(p).await   // p: BatchCancelParams
client.messages().batches().delete(p).await   // p: BatchDeleteParams
client.messages().batches().list(p).await     // p: BatchListParams
```